The beta header `managed-agents-2026-04-01` applies to serving custom tools (tools your own code runs) from self-hosted sandboxes in Claude Managed Agents. The feature has beta status on the Claude API and on Claude Platform on AWS. It is not eligible for zero data retention (ZDR), apart from self-hosted Managed Agents under Legacy ZDR. Sessions are stateful resources, so their transcripts persist until you delete them.